**New here: do I have to sit and watch while Claude runs my eval?**

*My app's eval is slow, and I'd like to keep asking questions during `/claude-api hillclimb`.*

You don't. A single eval run can take anywhere from minutes to hours, so in an interactive session the loop launches the runner (the eval command) through `Bash` with `run_in_background: true`. The conversation stays free, and you can ask questions while the cases execute. When the runner exits, the session gets a completion notification, and the results are then checked on disk before a score is reported. SDK sessions that stay open also background the runner. One-shot `-p` runs don't, because background work stops when such a run ends.